**Q: Weird one. My bash script launches `claude self-hosted-runner`, and later my own script dies with a write error, `Resource temporarily unavailable`. What's the runner got to do with my script's output?**

They share a pipe. Your start script shares its stdout or stderr with the process it launches, whether that's `claude self-hosted-runner` or the orchestrator for Claude Code self-hosted environments (public beta, Team and Enterprise plans). That process switches the shared pipe or socket to non-blocking mode. Once the pipe is full, a write from your script no longer waits. It fails with this operating-system error, and under `set -e` the script exits.

To stop it, send the launched process's output to a file that your script's user can create by appending `>> "$HOME/claude-runner.log" 2>&1` to its command, ahead of any `&`.